**Changing inbound message handling without editing a file**

Typing `/config crossSessionInbound=value` won't work, because Claude Code rejects that shorthand for this particular key. You can still switch between `accept`, `hold` and `refuse` for cross-session messages interactively on v2.1.232 or later, and the choice is saved in your user settings. The option disappears when the key is already set by managed settings or by the `--settings` flag, as your user value would have no effect. Open `/config` and look for the row named **Messages from your other sessions**.